**Security asked which calls change a secret on something that's already live in Claude Managed Agents. We use the Ruby SDK. What should I list?**

List two update calls, both under the beta `client.beta` namespace. A vault stores credentials for MCP servers, and `client.beta.vaults.credentials.update` replaces the tokens of one credential in it. A GitHub repository mounted on a session carries its own `authorization_token`, which `client.beta.sessions.resources.update` replaces.

```ruby
client.beta.vaults.credentials.update(
  credential.id,
  vault_id: vault.id,
  auth: {
    type: "mcp_oauth",
    access_token: "xoxp-new-...",
    expires_at: "2026-05-15T00:00:00Z",
    refresh: {refresh_token: "xoxe-1-new-..."}
  }
)

client.beta.sessions.resources.update(
  repo_resource_id,
  session_id: session.id,
  authorization_token: "ghp_your_new_github_token"
)
```

Each call acts on an existing object identified by its ID: the credential in the first case, the session's repository resource in the second.